A tabletop game-master bot has three clever tricks: players can rewrite an earlier scene, an older Claude model takes over when traffic spikes, and saved campaigns can be handed to a partner studio that has its own, unrelated account. The bot replays the model's thinking blocks (its stored reasoning) with each turn.

All three tricks run into limits on Claude Opus 5.6 and Claude Sonnet 5.6. The history-editing check, which concerns earlier turns being altered when thinking blocks are replayed, is enforced for every account on these models, so past scenes should stay as they were and revisions should arrive as new turns.

Their thinking blocks also don't carry to earlier models, so the older fallback cannot build on that reasoning. Finally, the blocks work only in the account that produced them or one linked to it, which excludes the unlinked partner studio.